An engineering manager is planning a release that depends on a fix one of her developers submitted to the Anthropic Terraform provider. The fix is tiny, its tests pass, and she asks whether it can go in right away without anyone else looking at it.

The answer in the project's CONTRIBUTING.md is no. "All pull requests require review from at least one maintainer before merging." The rule covers every pull request to anthropics/terraform-provider-anthropic, so the small size of this change does not exempt it. Passing tests are a step the contributor completes before opening the pull request, and the maintainer's review is a separate requirement. The manager plans around the fact that the fix will be merged only after at least one maintainer has reviewed it.